A dermatology researcher's draft protocol bars pregnant people from the trial and adds only that others "should use birth control." A reviewer on her team asks which kinds would count.

The answer comes from the eligibility guidelines of the NIH/FDA protocol template that accompanies the clinical-trial-protocol skill in Anthropic's anthropics/healthcare repository. When reproductive status is an eligibility criterion, the protocol should provide specific contraception requirements. The template gives pregnancy, lactation and reproductive potential as examples of reproductive status, and licensed hormonal or barrier methods as examples of specific requirements. The guideline is conditional: it applies where reproductive status is used to decide eligibility. Since this trial excludes pregnancy, the researcher replaces her general phrase with a statement of the contraception methods that participants of reproductive potential must use.